Looking through the stored data behind her plant's dashboards, a manufacturing analyst needs to locate one particular day and one particular nonconformance. The Claude for Manufacturing plugin uses two collections, each with a fixed key shape and a contract file for its records.

The `pulse_days` collection holds one record per production day. Its key is `<site>_<YYYY-MM-DD>`, for example `Fairview_2026-08-31`, and its records follow `contracts/pulse-day-record.md`. The `ncrs` collection holds one record per NCR, the plugin's nonconformance write-up. Its key is `<site>_<ncr_ref>`, for example `Fairview_NCR-2026-0141`, and its records follow `contracts/quality-register-record.md`.

She builds the key from the site name plus either the date or the NCR reference. Since the skills write with `set` by key, each key points to a single record, however many times that day or NCR was run.